Every Friday, Adaeze compiles a short digest of vendor updates for the engineering managers at her publishing company, sorted by the kind of account each update concerns. This week she had an item about a speed option for a coding tool and needed to decide where to file it.

The item was Anthropic's changelog entry of November 10, 2026, titled "Fast mode in Claude Code is now supported on Google Cloud." The entry carried its own labels: the account type was API, the feature was Fast mode, and the department was Engineering. Adaeze filed it under API accounts.

Her summary kept the conditions that the entry gave. Fast mode works with Claude Fable 5.2 in the Global, US, and EU regions, it requires Claude Code 2.1.322 or later, and Claude Code falls back to standard speed if Google Cloud refuses it.